**Showing more or less detail in a Claude Desktop transcript**

The chat in Claude Desktop's Code tab can display more or less of what Claude does. The keyboard route is Ctrl+O, on macOS or Windows, which steps from one level of detail to the next. With the mouse, click **⋯** after the session title and find **Transcript view**, which sits inside **View options** when the menu lists that entry instead. The levels you are choosing between are called view modes.